**How to open an inquiry with customer-inquiry-intake**

These are the opening moves that the customer-inquiry-intake skill, part of the Claude for Manufacturing plugin, sets out for Claude when a customer's request for quotation (RFQ) arrives.

1. **Find the plant setup.** Run this command from the task's own folder, and never `cd` into the plugin:

```
python3 -I <this skill's folder>/../../shared/scripts/plant_setup.py find
```

Carry out its `setup_page_first` step, then read the profile at `profile_path` and any rate at `rates_path`. The plant's constraint set and its capability profile, which was captured during `onboarding`, are under `## Plant context`. For actual cost on comparable prior jobs, use the `production_work_orders` actual-cost columns in the dataset.

2. **Check whether the inquiry is already open.** Before building a form, search `## Open inquiries` on the Open work page for the RFQ reference, or for the customer and part. On a match, resume that form at its `paused_at_step` and announce it in the first line of the reply: *"Picking up EH-RFQ-0912 from your Open work page, paused at step 5."* A customer's answer pasted into a new chat is enough to resume, even with nothing attached.

3. **Take in what is available.** A pasted email or an uploaded PDF is sufficient, since no connector is required. The skill can also read Microsoft 365 mail, attachments and document libraries, and the plant's ERP system (Oracle NetSuite or Infor M3) for closed-work-order actual cost and quote history. Infor M3 supplies no prior quotes, so in that case they come from documents only.

4. **Keep the package together.** Several attachments make one inquiry with several line items, never several inquiries. Record dates and quantities per line, because parts in one package can legitimately differ. If the RFQ revises an earlier one, link the two rather than creating a duplicate.